Code copied from a colleague's virtual machine fails inside a public library's Azure Functions app, which is meant to have Claude write blurbs for new arrivals. The call to `169.254.169.254` never gets through.

That address belongs to the Azure Instance Metadata Service (IMDS), which is not reachable on App Service, Functions or Container Apps. To use Workload Identity Federation (WIF) with the Claude API on these three platforms, the workload requests its managed identity token from a different local endpoint, described by two environment variables:

```
URL:     value of IDENTITY_ENDPOINT
Header:  X-IDENTITY-HEADER: <value of IDENTITY_HEADER>
Version: api-version=2019-08-01
```

The version changes too: IMDS uses `2018-02-01`, while this endpoint uses `2019-08-01`. The response provides the Microsoft Entra ID token that the app exchanges at `POST /v1/oauth/token` for the short-lived Anthropic access token it uses to call Claude.